**My request to the Claude API's Plugins endpoints came back with `scan_pending`. I think I just need to wait and try again. Is that correct?**

That's correct. `scan_pending` arrives with HTTP status 409 and means that the content scan of a Plugin version is still running. Retry the request once the scan finishes. The `details` object, `ScanPendingErrorDetails`, carries `error_code: "scan_pending"` and a `plugin_version_id` string that tells you which version is being scanned.

Don't confuse it with `scan_failed` (HTTP 400), which says that the version did not pass its content scan and cannot be served. A 409 can also be `plugin_name_taken`, so read `error_code` before deciding to retry.